Marek maintains a webinar tool, and his caption panel always opens as though captions are off, even when they were already running before the panel appeared. He needs the panel to learn the real state when it loads.

The React `LiveTranscription` example in the Zoom plugin (anthropics/knowledge-work-plugins) handles this for the Zoom Video SDK for Web. It first obtains the transcription client from the SDK client. Then, inside `useEffect`, it reads the current status and copies `isLiveTranscriptionEnabled` into its `isEnabled` state, which starts as `false`.

```typescript
const [isEnabled, setIsEnabled] = useState(false);
const transcriptionClient = client.getLiveTranscriptionClient();

useEffect(() => {
  const status = transcriptionClient.getLiveTranscriptionStatus();
  setIsEnabled(status.isLiveTranscriptionEnabled);
  // event listeners follow
}, [client, transcriptionClient, interimMap]);
```

The transcription client is meant to be fetched after joining the session, so Marek renders the panel once the join has happened.